**I summarize long transcripts and want as much output as will fit. If input plus output outgrows the window mid-answer, do I get anything back?**

You do. When Claude reaches the model's context window limit before it reaches your `max_tokens` value, generation stops and the Messages API returns `stop_reason: "model_context_window_exceeded"`. What was generated is a valid response, limited by the window, so use it as truncated output. For a summary, you could append a notice telling the reader it's incomplete.

That stop reason is what lets you request the maximum possible tokens without knowing exactly how large each transcript is. The API can return it on Claude 4.5 and later models. On earlier models, enable it with the beta header `model-context-window-exceeded-2025-08-26`.